`examples/webhook-server.md` is the webhook example in `build-zoom-rest-api-app`, the Zoom REST API reference skill of the partner-built Zoom plugin in Anthropic's knowledge-work-plugins repository. The file shows an Express.js server and covers three parts of setting up Zoom webhooks: CRC validation, signature verification and event handling. The skill links to it from step six of its seven-step Quick Start Path, "Set up webhooks", which follows the step on handling rate limits.